Which kind of Claude project fits depends on what you need from it. If colleagues have to work from it and you're on a Team or Enterprise plan, you need the kind kept in your Claude account, which has no local folders: a claude.ai project. If Claude should work with folders on your own machine, you need the kind that exists only on that computer and offers no sharing with teammates, which is a Cowork project. The two are stored independently.